**We call Claude on Vertex, our manifest says `anthropic[vertex]`, and the project is managed with uv. Besides the version number, what do I touch when going to 1.x?**

Leave the bracketed part alone and refresh the lockfile. The extras of the `anthropic` Python SDK, the optional install groups written in brackets, are unchanged in 1.x: `anthropic[bedrock]`, `anthropic[vertex]` and `anthropic[aiohttp]` all stay as written. In a range style your requirement becomes `anthropic[vertex]>=1,<2`.

Next, regenerate the lockfile with the tool that the project already uses, which for you is:

```
uv lock
```

The equivalents elsewhere are `poetry lock`, `pip-compile` and `pipenv lock`. Note that 1.x also requires Python 3.10 or later.